Billing and identity metadata go to one party, and inference inputs and outputs go to another, when a customer uses Claude Platform on AWS. AWS handles the metadata under the marketplace model. The model inputs and outputs have Anthropic as their data processor. The terms that customers of this offering are subject to are Anthropic's data use terms.